A hook in Claude Code runs something automatically at a point in Claude Code's lifecycle, for example after every file edit. The thing it runs can be any of five kinds: a shell command, an HTTP request, an MCP tool call, a prompt to a model, or a subagent. A Claude Code plugin stores its hooks in `hooks/hooks.json`, with the `hooks/` folder located at the plugin root.